**A stale refresh token as the cause of an OAuth revocation**

Presenting a refresh token that was already replaced or revoked can cause the OAuth connection that issued it, the consent an OAuth app was given, to be revoked. You will see a system actor in the `actor` field of that record, since no human took the action. In the Claude API compliance feed at `GET /v1/compliance/activities`, this cause appears as `"refresh_token_reused"` in the `reason` field of a `platform_oauth_connection_revoked` activity.